The earnings-analysis skill is part of the earnings-reviewer agent plugin in Anthropic's GitHub repository anthropics/financial-services. It creates professional equity research earnings update reports, which analyze a company's quarterly results. The skill applies only to companies already under coverage, and it follows institutional standards, naming the JPMorgan, Goldman Sachs and Morgan Stanley format as its model. Its instructions are in `plugins/agent-plugins/earnings-reviewer/skills/earnings-analysis/SKILL.md`.